While compiling an internal glossary, a technical writer at a game studio notices two entries with different names and an identical one-line explanation. He suspects that a colleague pasted the same sentence twice by mistake.

The duplication is accurate. In the Claude Compliance API, the Groups reference has two response objects, and both are described as "Group information for compliance responses." One is `GroupListResponse` and the other is `GroupRetrieveResponse`. A response object here is a named shape for data that the API returns.

The writer should keep both glossary entries, since these are two separately defined objects, and leave the shared description as it stands. What tells them apart at a glance is the middle word of the name: `List` in `GroupListResponse` and `Retrieve` in `GroupRetrieveResponse`.